**How to control where sec-default runs in your organization's Claude Code**

The `sec-default` mod ships inside Claude Code and keeps an organization's hooks, managed settings and permission rules beyond the reach of plugins a person installs. It works from the prepend tier, the organization's tier above the user tier where those plugins sit.

**To hold it in place across launches,** put managed settings on the machine. People decide how they sign in before a launch, so a seat that depends only on a Team or Enterprise plan follows the sign-in the next time Claude Code starts.

**To choose its position,** define `prependPlugins` in managed settings. Once defined, that list is the entire prepend tier, and `sec-default` runs there only if you name it as `sec-default@builtin`. The line below places a plugin with a made-up name ahead of it:

```json
"prependPlugins": ["acme-guard@acme-tools", "sec-default@builtin"]
```

**To go without it,** define the list and omit `sec-default@builtin`. Your list decides at every reload. One case overrides this: a Cowork cloud session that asks its organization for its managed settings seats the mod by default, and leaving it off a `prependPlugins` list there does not unseat it.

**Do not expect `--plugin-dir` to stand in for a managed seat.** The mod can be loaded that way, since it is an ordinary plugin folder. Its important move, `next.to`, which continues an event past the user tier, is refused outside a managed tier, so the copy you load can only pass.